Laundromat chains feed machine fault codes into a service that has Claude write repair tickets. The developer plans to find a chain's messages later by filtering on the identifier sent with each call, but that value is identical for every chain.

This is expected on the whole-application path of Enterprise Frontier Safeguards (EFS) on Claude Platform, where a company that holds the key and bucket and answers No about its end users has one user profile for everything. Each request goes through the workspace with EFS on and includes the profile's ID in a header:

```http
anthropic-user-profile-id: <your user profile ID>
```

A shared profile can't distinguish one chain from another. To keep that link, the service writes its own customer ID for the chain into its logs next to each message ID.